An aquarium shop's Rust service answers questions about fish care with Claude. When a call fails, it runs regular expressions over the printed error, hunting for words like "timeout" and "limit" to choose a reply for the customer.

Those patterns should go. In the Claude API Rust SDK (currently in beta), the message text is never the thing to match on. A failed call returns a `CallError`, whose variant says what sort of failure occurred: `CallError::Timeout` for a timeout, `CallError::Api` for an API error. Inside `CallError::Api`, `kind()` returns an `ApiErrorKind` to compare against.

```rust
use anthropic::{ApiErrorKind, CallError};

match client.messages().create(params).await {
    Ok(message) => println!("{}", message.text()),
    Err(CallError::Timeout(error)) => eprintln!("Timed out: {error}"),
    Err(CallError::Api(error)) if error.kind() == ApiErrorKind::RateLimit => {
        eprintln!("Rate limited: {error}");
    }
    Err(error) => return Err(error.into()),
}
```

The text is still printed in the log lines, but it takes no part in the branching.